`/pipeline-review` is a skill included in the Sales plugin for Claude Cowork. Its job is to analyze the health of a sales pipeline, and it does three things with the deals it looks at: it puts them in priority order, it flags risks, and it produces a weekly action plan. It also serves as a starting point for a renewal risk audit, where accounts up for renewal are scored for risk.